Viktor, a repository admin, has just added a second app so that Claude can approve the pull requests it opens itself. Now he has the branch settings open and wonders whether the required check should point to the new app. The existing bot pull requests also still show no approval.

The new app is the Claude Approvals GitHub App, which Claude needs, installed and linked, before it can approve pull requests that `claude[bot]` opened. Viktor should leave the required check's source as it is, because the Claude GitHub App still reports the **Claude Approvals** check.

What remains is a rerun. On an open pull request that `claude[bot]` opened, he posts a new comment, using his write access, with this alone on the first line:

```
@claude approvals rerun
```

Approvals evaluates the latest commit again. Classifiers can run during that evaluation and are billed.